A dot and a length of 100 characters show how the two naming rules for custom tools in Claude Managed Agents (beta) differ. `customer.email` is valid as an input parameter but not as the tool's own identifier. A 100-character string of letters is valid as the tool's identifier but too long for a parameter. Letters, digits, underscores, and hyphens are allowed in both places. The wider alphabet, which adds dots, and the 1–64 character range belong to property names in `input_schema`, while the 1–128 character range belongs to the tool's `name`.